**Q: New to all this. What sort of big-picture financial analysis does the retiring QuickBooks connector let Claude do for a small business?**

By its own listing's description, "[Retiring] Intuit QuickBooks" turns a business's financial data into "clear, decision-ready insights" and also takes action on that data. Three areas of analysis are named: profitability, cash flow and balance sheet health. The connector can also benchmark performance, meaning it compares your business against similar businesses in the same industry and region. Keep the timeline in mind if you are only starting out: this connector stops working in January 2027, and the listing points users to "Intuit QuickBooks" to keep using QuickBooks in Claude.